**Reading a regular-expression search from a Claude Code hook**

A search through file contents in Claude Code has an expression, a scope, and an output form, and a PreToolUse hook sees all three before the call runs. The regular expression is `pattern`. Scope comes from two optional fields: `path` for a file or directory, and `glob` for filtering files. The output form is `output_mode`, which is `"files_with_matches"` unless the call sets `"content"` or `"count"`. Ignoring case is the boolean `-i`, and matching across lines is the boolean `multiline`. Together they form the `tool_input` of the `Grep` tool.

```json
"tool_input": {
  "pattern": "TODO.*fix",
  "output_mode": "count",
  "multiline": true
}
```